**Is there a way to have Claude Code handle the Google Cloud KMS encryption key setup instead of doing it all by hand?**

Yes. Claude Code can set up a customer-managed encryption key (CMEK) with Google Cloud KMS for you. Give it this prompt:

```text
/claude-api help me configure a customer-managed encryption key with Google Cloud KMS
```

The usual prerequisites for the feature are that CMEK is turned on for your organization, the Compliance API is on, and Anthropic has approved your organization for Access Transparency. Keep your Anthropic organization ID handy (the UUID without the `org_` prefix), because creating the key requires it.